**Q: How does my agent know when to stop looping, and what if one response contains several tool calls?**

Check `stop_reason`: anything other than `"tool_use"` ends the loop. For several calls, build one `tool_result` block per `tool_use` block and send them together in a single user message. This Python loop for a thinking agent on the Claude API does both:

```python
while True:
    response = send()
    messages.append({"role": "assistant", "content": response.content})
    if response.stop_reason != "tool_use":
        break
    results = [
        {
            "type": "tool_result",
            "tool_use_id": block.id,
            "content": RECORDS.get(str(block.input["id"]), "Not found"),
        }
        for block in response.content
        if block.type == "tool_use"
    ]
    messages.append({"role": "user", "content": results})
```

`send()` wraps `client.messages.create`, and `RECORDS` is a lookup dict. Append `response.content` whole, because edited or rebuilt thinking blocks cause a 400 error.